**Troubleshooting: train score climbs, test score stays flat**

*Setting.* You are hill-climbing a Claude-powered app, changing it round by round against a fixed eval. An analyzer reads transcripts from the train slice to propose changes, and the test slice is scored but never read.

*Symptom.* Several rounds show a healthy gain on train and no movement on test.

*Cause to check.* This pattern is the signature of a train slice chosen for low baseline scores, meaning low scores from the unmodified app. Two things go wrong with such a slice. The analyzer sees only pathological cases, so its changes are tuned for the tail. Cases picked because they scored badly also regress toward the mean when re-run, so they tend to look better whether or not the change helped.

*How it could have been caught.* Right after the baseline run, the train mean and the test mean should match within noise. A train slice filled with the worst cases sits below test. A mismatch at that point calls for re-drawing the split before round 1.

*Correct setup.*

- Draw train and test at random, stratified by `tags[0]` (the first tag on each case), and never by baseline score.
- If the worry was that train would hold too few failures, enlarge train. A handful to a couple dozen failures is enough to show a pattern.
- Let the analyzer focus on the failures that the random draw happened to put in train.

The time for re-drawing is before the loop starts. Once rounds are under way, the split is meant to stay fixed.